# A pairing session on adding tools with the Claude API Java SDK

*Two engineers are extending a support bot written in Java.*

**Priya:** I want to start with the memory tool. Do I need the beta client?

**Tomas:** No. It is non-beta, so stay on `client.messages()`. Import `MemoryTool20250818` from `com.anthropic.models.messages`, and the builder takes no arguments.

```java
.addTool(MemoryTool20250818.builder().build())
```

**Priya:** Tool search is next. Can I copy that line and swap the class?

**Tomas:** The package and the non-beta path are the same, but you also set the type on the builder.

```java
.addTool(ToolSearchToolRegex20251119.builder()
    .type(ToolSearchToolRegex20251119.Type.TOOL_SEARCH_TOOL_REGEX_20251119)
    .build())
```

**Priya:** For our own refund tool I plan to use strict tool use. Which dated class is that?

**Tomas:** The two types for strict tool use are `Tool` and `Tool.InputSchema`, with no date in either name. It is also a non-beta feature.

**Priya:** Last item: the ticketing team runs an MCP server, and we want to reach it with the MCP connector.

**Tomas:** That one differs twice over. It is in beta, so the call is `client.beta().messages()`, with the `MessageCreateParams` from `com.anthropic.models.beta.messages`. And it takes two builder calls, one for the server and one for the toolset that names the server.

```java
.addMcpServer(...)
.addTool(BetaMcpToolset.builder().mcpServerName(...).build())
```

**Priya:** So `.addMcpServer(...)` alone is incomplete.

**Tomas:** Right, the request needs the `BetaMcpToolset` too.